When the Claude API succeeds in summarizing messages on request, it returns a single item: a signed block of type `compaction`, with no other content beside it. Code that handles on-demand compaction, available under the `compact-2026-09-04` beta, can recognize this outcome from the response's `stop_reason`, which has the value `"compaction"` when the summary was written.